Replies may read as more concise and direct after a Claude API application moves from Claude Haiku 3 or Claude Haiku 3.5 to Claude Haiku 5.5. That style is characteristic of Claude 4 and later models, which also need to be given explicit direction. Since Claude Haiku 5.5 belongs to that group, prompts carried over from the older Haiku models should be read again with this in mind. The migration step that covers it is the prompt review.